A sailing-school logbook app offers Claude account login to new students, and two feature cards have arrived. The first says the server must get a new ID token some time after login. The second lets students who already use a password attach their Claude account.

Both cards change Step 1 of Sign in with Claude (beta), the step that sends the user to `https://auth.claude.com/oauth/authorize`.

- **A new ID token later:** ask for a refresh token. The ID token is what `auth.claude.com` returns to your back end in Step 3.
- **A user who is already logged in to your product and is adding Claude as a login:** start from a form, not a link.

One other case alters the step as well: a pushed authorization request keeps the URL's values out of the browser.